A visitor may open a link to a Claude artifact and find that the parts relying on connected apps or on Claude itself do nothing. This is expected in two cases: the visitor is outside the Team or Enterprise organization that shared the artifact, or the visitor has not signed in. It is a limit of sharing by link, the method enabled by External sharing or by allowing an individual artifact.